Each quarter, an administrator at a design agency reads through accepted Model Context Protocol (MCP) proposals to see which ones affect the safety of the servers his team runs. One is about leadership handover, and he is unsure whether it belongs on his list.

SEP-2085, Governance Succession and Amendment Procedures (created 2025-12-05, Final status), states that it has no direct security implications. It does claim an indirect benefit: clear succession procedures support security by ensuring continuous responsible stewardship of the MCP project, including security-related decisions. The procedures say who governs when a Lead Maintainer leaves: the remaining Lead Maintainers, or, if none remain, the Core Maintainers by two-thirds vote until a new one is appointed.

He can log it as having no direct security impact, with a note on continuity. SEP-2085 records the accepted design, not later changes.